In Go, emptying a self-hosted Claude Managed Agents queue after a webhook takes a goroutine started from `context.Background()`, so the work continues after the HTTP handler acknowledges the delivery. Inside it, the poller should not block, should re-claim items leased to a dead worker with a value of 2000 milliseconds, should end when no work remains, and should not post stop signals. The constructor that takes these settings is `environments.NewWorkPoller`.

```go
environments.NewWorkPoller(ctx, client, environments.WorkPollerOptions{
	EnvironmentID: environmentID, EnvironmentKey: environmentKey,
	BlockMs: param.Null[int64](), ReclaimOlderThanMs: param.NewOpt[int64](2000),
	Drain: true, AutoStop: param.NewOpt(false),
})
```